**Two browser tabs show different totals**

Marcus keeps an expense view open on his laptop and his desktop. After a receipt arrives, one screen shows the old total until he reloads, so he has been polling on a timer.

The design for the TypeScript email agent demo in `anthropics/claude-agent-sdk-demos` replaces that polling with a push. Its UI State and Components Specification, a design spec rather than a description of shipped behavior, has the server broadcast a WebSocket message to all clients whenever a UI state instance (persistent, structured data with its own ID) is created or updated:

```typescript
{
  type: 'ui_state_update',
  stateId: string,
  data: unknown // The full state object
}
```

`stateId` names the state that changed, such as `financial_dashboard`. The `data` field carries the full state object, so Marcus's client can replace its stored copy with what arrives instead of merging partial changes.